`limit` is an optional numeric query parameter of the List Project Tag Values endpoint in the Claude Admin API. It sets how many items are returned per page. When it is omitted the page size is `20`, and it accepts values from `1` to `100`. This request asks for the largest page:

```
GET /v1/organizations/apps/project_tag_keys/{project_tag_key_id}/values?limit=100
```

List Project Tag Values is part of the Admin API for project tags, which eligible Claude Enterprise organizations can use in beta.